A webcomic publisher's agent posts new pages to syndication sites. To free up the main server, the team moved the browser to a separate machine while the agent process stayed where it was. Nobody touched the upload settings, since they had worked for weeks.

Those settings no longer guard anything on the new machine. In the beta browser toolset, `BetaLocalFilePolicy` (Python SDK) and `BetaNodeFilePolicy` (TypeScript SDK) are file policies that examine paths on the filesystem of the process running the SDK. A path approved there says nothing about what the same path holds on another host, so protection extends only to a browser sharing that filesystem.

The team can bring the browser back to the same filesystem as the SDK process and keep the shipped policy. If the browser stays remote, the toolset's separate setup for remote and hosted browsers applies instead.